An aging inventory database at an auto-parts distributor occasionally locks up, and the MCP (Model Context Protocol) server in front of it goes quiet. The ordering agent's lookup then just sits there. A developer considers writing a watchdog script to restart things.

The agent runs on Claude Managed Agents (beta), with a self-hosted sandbox worker acting as the MCP client and serving the server's tools as custom tools. The fix belongs on that client: give it a timeout. In Python, pass `read_timeout_seconds` when opening the session:

```python
from datetime import timedelta

async with (
    streamable_http_client(MCP_SERVER_URL) as (read, write, _),
    ClientSession(
        read, write, read_timeout_seconds=timedelta(seconds=60)
    ) as mcp_session,
):
    await mcp_session.initialize()
```

A hung call now ends as an error result instead of stalling, so the failure arrives sooner and is easier to read. The `streamable_http_client` name requires `mcp` 1.24 or later.